**Q: I do R&D at a biotech startup, and a friend in academia keeps talking about the Claude Team plan for scientists. We're for-profit, so I gather we can't get it. Does that mean we miss out on the features too?**

Only the pricing is out of reach. According to Anthropic, for-profit organizations and anyone else who doesn't meet the eligibility criteria for the Claude Team plan for scientists can get the same capabilities through Claude Team and Claude Enterprise, at standard pricing. The scientists' plan itself consists of everything in Claude Team, offered at a promotional rate to verified research groups. To pick between Team and Enterprise, your startup can compare plans at claude.com/pricing or contact Anthropic's sales team for help choosing the right fit.